**Were Claude 1 and Claude 2 pulled from the Claude API at the same time?**

No. The two generations had separate milestones. Anthropic announced the deprecation of the Claude 1 models on September 4, 2024, and then retired the Claude 1 and Instant models on November 6, 2024. Claude 2 came up later: on January 21, 2025, Anthropic announced the deprecation of Claude 2, Claude 2.1, and Claude Sonnet 3.

Be careful with the wording when you record these dates. November 6, 2024, was a retirement, while January 21, 2025, was a deprecation announcement. As the Claude 1 timeline shows, those are different events, so the January date should not be logged as the day Claude 2 was retired.